A consultant leaves Claude Code sessions running in the background overnight and fears coming back to work that stopped because her sign-in lapsed. Claude Code 2.1.203 added a warning when a login is about to expire, so she can re-authenticate before background sessions are interrupted.

The same release added a grey ⏸ badge to the footer in manual permission mode, making the active mode always visible. In VS Code, it added a Settings toggle named "Enable Remote Control for all sessions".

One change matters to her client, who builds MCP servers that supply tools to Claude Code. Since 2.1.203, the session's additional working directories are included in MCP `roots/list`, and Claude Code sends `notifications/roots/list_changed` when that set of directories changes.